An adjunct attorney has agreed to supervise students in a family law clinic. Before she reviews her first AI-assisted petition, she wants to know how it was made and what markings to expect.

The draft skill in the legal-clinic plugin, from Anthropic's claude-for-legal repository, gives Claude a fixed sequence. Claude is told to match the document type to a template, then gather facts from the case notes, flagging missing ones and never guessing. It then applies the jurisdiction's formatting and writes the draft with three kinds of inline flags:

- `[FACT NEEDED]` marks a fact that the case notes don't have.
- `[VERIFY]` marks a legal or factual assertion to check before filing.
- `[UNCERTAIN]` marks a point where the skill is unsure.

The output is to carry a prominent AI-assisted label, a student review checklist and supervision routing.